Every Monday, a developer at a hotel chain re-exports a spreadsheet that maps staff emails to departments. Her service, which screens employee requests to Claude, uses it to apply kitchen rules to chefs and front-desk rules to receptionists.

The export is largely unnecessary. Her service is an AI security server for Inference hooks, the Claude Enterprise-only feature in which Anthropic sends each governed request to the organization's HTTPS endpoint for an allow or deny verdict. The request's `actor.groups` field names the groups the user belongs to, covering both groups created in claude.ai and groups provisioned by the identity provider. Each object in the list gives one group's `name`:

```json
"groups": [{ "name": "Finance" }]
```

An empty list, `[]`, says the user is in no groups. A null or missing value is a separate case: it means the groups aren't known.